The `confirm` function of the computer toolset (the beta computer use class in Anthropic's TypeScript SDK and Python SDK 1.12.0 or later) is called before every action Claude requests. It sees the action and its input, but not the screen. A person watching the desktop, by contrast, can see what sits at the point Claude wants to click. One pattern is therefore to have `confirm` approve screenshots automatically and send every click and every `type` action to that human operator for approval.